**Measuring the Value of a Claude Cowork Rollout**

Claude Cowork is Anthropic's agentic product for multi-step knowledge work: a user delegates a task and returns to a finished deliverable. An organization that rolls it out tracks success by asking three questions in order. Are people using it? How deeply? Is it paying off? The first covers adoption, with measures such as activation rate and week-2 retention. The second covers engagement, such as sessions per active user and uptake of connectors, skills and plugins. The third covers value.

Value is the hardest of the three to measure. The figure that comes most easily, time saved, leaves out the largest source of impact, which is work that was not happening at all before. A team that begins producing an analysis it could never staff has gained something that a tally of saved hours does not record.

Administrators therefore anchor value measurement on three narrower questions:

1. What new work is getting done that was not feasible before?
2. What business outcome is tied to that new work?
3. Where time is being reclaimed, what is it going toward?

The answers come from user surveys that run on a recurring basis and are tied to specific workflows.

The order of the three main questions also guides diagnosis. Laid out as table columns, they run from adoption on the left through engagement to value on the right, and the rule for an underperforming column is to look left first. Low value almost always traces back to an upstream problem: people are not using Claude Cowork, or they are using it shallowly. An administrator facing weak value results should examine activation and depth of use before drawing conclusions about the payoff.